The Checkatrade plugin for Claude comes with two tools, which its marketplace listing names as follows:

```
bookExpressJobV1
findTradespeopleV1
```

The plugin itself is for finding local tradespeople in the UK and for booking Checkatrade Express jobs, the fixed-price options available for common, straightforward work such as boiler servicing.